**Timeline of a progressively rendered component in commerce-agents**

In anthropics/commerce-agents every UI component has one spec, a `PresentationComponent` in `commerce_common/presentation.py`, naming its tool, the `component` string for the host, the `payload_model` that validates arguments, and the `enrich` hook. A spec that also has an `enrich_partial` hook is rendered while its arguments are still arriving, in this sequence.

**Request assembly.** `with_eager_input` in `commerce_common/prompt_assembly.py` marks the tool `eager_input_streaming`.

**Arguments begin to stream.** The orchestrator runs `parse_partial_json` over the buffer. A string that is still being written is omitted along with its key.

**Partial enrichment.** The orchestrator calls `enrich_partial`. Such hooks are synchronous and join only from session state. The shopping role has `partial_products`, `partial_comparison`, `partial_plan` and `partial_guide` in `shopping_agent/enrichment.py`; the merchant role has `partial_metrics`, `partial_digest` and `partial_change_preview` in `merchant_agent/enrichment.py`.

**Frames go out.** Whenever `partial_signature` changes, `StreamedRound.frame` in `commerce_common/turn.py` yields a `ui_partial` event. With `eager_partial_frames` on the config, every visible change produces one. Like the other events listed in the docstring of `commerce_common/streaming.py`, among them `cart_update` for the whole cart after a cart write and `change_update` for a change record after it moved, it is framed by `to_sse`, and a host skips types it does not recognize.

**Completion.** The final `ui` event, holding one enriched component, bears the same `stream_id` as the partial and replaces it.

**If the input is not JSON.** Input that streams as non-JSON text is returned to the model as an error result, and the round continues.